**Q: What comes back from Zoom's devicecode endpoint?**

Five fields: `device_code`, `user_code`, `verification_uri`, `expires_in` and `interval`. This call to `/oauth/devicecode` opens Zoom's Device Authorization Flow, and the Zoom plugin's OAuth flows guide shows this sample response:

```javascript
{
  device_code: "GmRhmhcxhwAzkoEqiMEg_DnyEysNmsh6JCl-fNkAghaUg",
  user_code: "ABC-DEF",
  verification_uri: "https://zoom.us/activate",
  expires_in: 900, // 15 minutes
  interval: 5 // Poll every 5 seconds
}
```

The device sends `device_code` when polling for a token and shows `user_code` and `verification_uri` to the user. In the sample, the verification address is `https://zoom.us/activate`, `expires_in` is 900 seconds, which is 15 minutes, and `interval` asks the device to poll every 5 seconds.